**Q: Reviewing a runbook from a teammate. It retires our Enterprise Frontier Safeguards S3 bucket like this: remove Anthropic's IAM roles, then switch the workspaces in the Claude Console. Good to approve?**

Send it back, because the sequence is reversed. For Enterprise Frontier Safeguards (EFS, in beta), the Claude Console procedure for a customer-owned Amazon S3 bucket runs in this order:

1. Take the bucket off every workspace that uses it.
2. Keep the bucket, with Anthropic's access intact, while **Storage destinations** lists it as **Draining**, the status of a bucket that a workspace used before and none uses now.
3. Remove Anthropic's access as the final action.

The third step waits until the storage destination's delete finishes or your Anthropic account team tells you to go ahead.